During an on-call shift, Stefan notices that traces from Claude have stopped showing up in his monitoring tool. He wants to know when a delivery last worked and what went wrong since.

The Claude API's List Telemetry Destinations endpoint (`GET /v1/organizations/telemetry_destinations`) is a place to look. In its example response, a destination carries a `delivery_health` object, and nested inside it is `traces` with three fields:

```json
"delivery_health": {
  "traces": {
    "last_error": "last_error",
    "last_error_at": "2019-12-27T18:11:19.117Z",
    "last_success_at": "2019-12-27T18:11:19.117Z"
  }
}
```

Stefan finds his destination in the `data` array, reads `delivery_health.traces.last_error`, and compares the `last_error_at` timestamp with `last_success_at`. This object is separate from the destination's top-level `traces` object, which holds `content_mode`, `enabled`, `endpoint_url` and `max_content_bytes`.